Group-to-role mapping is how self-hosted Claude Managed Agents separates the callers of one deployment. With single sign-on turned on, you map groups to either the `developer` role or the `user` role, and you keep the server API key for administrators only. Where a deployment exists to serve one trust level, be selective: only callers allowed at that level should receive a role, and no `default_role` should be set.